**The borrow checker says `params` was moved after my first `create` call. How should a multi-turn Claude loop with compaction own its params in Rust?**

Make `params` mutable, lend it to the call, then reassign it. With the Claude API Rust SDK's compaction beta, the pattern is:

```rust
use anthropic::types::beta::messages::{
    BetaCompact20260112Edit, BetaContextManagementConfig, BetaMessageParam, MessageCreateParams,
};

let mut params = MessageCreateParams::new("claude-opus-5-6", [BetaMessageParam::user("Hello")], 16000)
    .add_beta("compact-2026-01-12")
    .context_management(BetaContextManagementConfig::new().add_edit(BetaCompact20260112Edit::new()));
let message = client.beta().messages().create(&params).await?;
params = params.add_message(message);
```

Passing `&params` leaves you holding the value for the next turn. Append the whole `message`, since it preserves the reply's compaction blocks, which `message.text()` doesn't keep. Don't append a reply that is empty, refused or cut off in a tool call.